Teams that defend hospitals, utilities, financial systems and the software supply chain already depend on existing security products, and Anthropic argues that the quickest route to giving them frontier capabilities runs through those tools. For that reason it turned to cybersecurity technology and services partners, many with Claude Opus products already built for alert triage, threat identification and vulnerability remediation. On August 21, 2026, Anthropic said "We're early in this work" about the effort with these partners and others, which was to build Claude Mythos 5 into their products and services.